Someone who discovers a security problem in the anthropics/claude-cookbooks repository is asked to report it privately. This route differs from the help channels that the Claude Cookbooks contributing guide lists, which are GitHub Issues and the Anthropic Discord. For a security report, the guide gives an email address as the destination: security@anthropic.com.